# Anatomy of a `user_profile.program_status_updated` payload

Below is a sample of the webhook event that Anthropic sends to a platform offering Enterprise Frontier Safeguards (EFS) on Claude Platform:

```json
{
  "type": "event",
  "id": "whe_8c1d3e7a2f9b4d6e0a5c7f1b3d9e2a4c",
  "created_at": "2026-11-20T17:02:41Z",
  "data": {
    "type": "user_profile.program_status_updated",
    "user_profile_id": "uprof_011CZkZCu8hGbp5mYRQgUmz9",
    "id": "uprof_011CZkZCu8hGbp5mYRQgUmz9",
    "organization_id": "org_011CZkZBj9RsYd3wNcHvKq6t"
  }
}
```

**Two `type` fields.** The outer one reads `event`. The specific event name sits one level down, in `data.type`.

**Two `id` fields.** The outer `id` starts with `whe_` in this sample and belongs to the event. The inner `data.id` repeats the `uprof_` value found in `data.user_profile_id`, which names the customer's user profile. One EFS change can generate several events whose outer `id` values differ, so comparing them won't show that the events share a cause.

**The rest.** `created_at` is a top-level timestamp, and `data.organization_id` carries an `org_` value.

**What is absent.** No field holds the EFS status. To learn it, take `data.user_profile_id`, call `GET /v1/user_profiles/{id}`, and read `programs.efs` in the response. For this sample the request is:

```http
GET /v1/user_profiles/uprof_011CZkZCu8hGbp5mYRQgUmz9
```

**What the event claims.** It says that the status might have changed and nothing more. Occasions for sending it include Anthropic approving a customer, Anthropic withdrawing approval, a feature becoming `inactive`, and the platform ending EFS for a customer. The retrieved profile can also look the same as before: an event may arrive with no visible change in `programs.efs` (`Programs.Efs` in C# and Go).